Promptless is presented in its Claude marketplace listing as a fit for three kinds of documentation work. One is fixing pages that have become outdated after a product change. Another is drafting new content alongside the code that the content documents. The last is reorganizing sections of the documentation as a product grows. These use cases are the listing's own description of where the plugin suits.